Querying metric aggregates is the job named by the tool `query_metric_aggregates`, which appears in the Claude marketplace beside two other metric tools, `get_metrics` and `get_metric`. Events have one tool of their own in the same listing, `get_events`. All four belong to the Klaviyo plugin, and they form its event and metric tools.